Service accounts on Claude Platform are created by an organization admin, who uses the Service accounts page in the Claude Console (`platform.claude.com/keys/service-accounts`). The admin's job has a second part: adding the new service account to the workspace. You need this when replacing a legacy workspace key with a service account key, a Developer API key that acts as a service account, and no suitable service account exists yet.